**How do I get fast mode for Claude Opus 5.5 in Microsoft Foundry? We already have a regular Opus 5.5 deployment.**

You need a second deployment. On Foundry, Opus 5.5 fast mode is a separate deployment:

```
claude-opus-5-5-fast
```

It's available hosted on Azure only, so Foundry's other hosting option, Hosted on Anthropic, doesn't provide it.

Fast mode on Claude Opus 5.5 is priced at $8 / $40 and requires no beta flag. The `fast-mode-2026-02-01` beta that you may have seen in examples is what Claude Opus 5 needs for its research preview on the first-party Claude API.